Dele, a site reliability engineer, has a personal command named `steward` that summarizes on-call handoffs. He turned off Claude Code's built-in `/ship` and `/steward` pull request commands by setting `CLAUDE_CODE_DISABLE_SHIP` to `"1"` (v2.1.331 or later) and restarted. Then he noticed that the repository he works in contains its own `.claude/skills/steward/SKILL.md`.

Two things now carry the name `steward`: his command and the repository's skill file. When a custom command is named `steward` and the repository has that file, Dele needs to check which of the two runs.

He leaves the repository's file as it is, because PR Steward and the watch, Claude's ongoing work on a pull request, read it as instructions. To see whether his command loaded, he types `/` at the Claude Code prompt and looks for its description or first line.